SEP-2596 (created 2026-04-17, Final) anchors the deprecation clock for Model Context Protocol (MCP) features to the release of the specification revision that marks them Deprecated. The stated effect is that every feature deprecated in the same revision shares one earliest removal, the first revision released as Current on or after the minimum deprecation window elapses. Without that anchor, each feature would carry a separate date derived from whenever its own deprecation SEP happened to land.